**Cross-model thinking is platform-independent**

Cross-model reading of `thinking` blocks, meaning one Claude model using reasoning that another produced earlier in the conversation, works the same way on every platform. If a model reads another's blocks, as Claude Fable 5.1 does with Claude Opus 5, it reads them wherever both models are offered, Amazon Bedrock and Microsoft Foundry included. Lists that limit such a pair to named platforms are out of date. The account rules of preserved thinking continue to apply.